`external_key_id` sets a workspace's external key when an Admin API request includes it in `POST /v1/organizations/workspaces` or `POST /v1/organizations/workspaces/{workspace_id}`. The keys themselves are created and changed with these requests:

```
POST /v1/organizations/external_keys
POST /v1/organizations/external_keys/{external_key_id}
```

In a Claude Console organization all of these are sensitive actions in the storage and encryption group, which changes where data is stored or how it is protected. They need an `org:admin` access token by default.